**What do I need in hand before tightening the policy?**

*Three Claude workspaces share our AWS KMS key, and one already has data encrypted with it. What edit restricts the key to those three, and what values do I collect?*

The edit is a swap: replace the existing `AllowAnthropicCMEKCrypto` statement in the key policy with a version that includes the compartment condition. Collect your Anthropic organization ID and the compartment ID (the identifier the policy uses for a workspace) of every workspace that uses this customer-managed encryption key, so all three in your case. A workspace left off the list can't use the key.

One warning applies to you directly. A key that already protects data needs one more statement in addition to the replaced one, so the swap alone isn't the complete policy for your key.